**`anthropic_workspace` and `anthropic_service_account` on destroy**

`anthropic_workspace`, a resource in the Anthropic Terraform provider, is archived permanently when `terraform destroy` removes it, and the workspace's Developer API keys are archived in the same step. `anthropic_service_account` follows a matching pattern: the account and its service account keys are archived for good. Neither action can be reversed. Deletion protection overrides both outcomes: some resources of the provider have it, and while it is on for a resource, the destroy ends in an error.